Agent creation is the point at which a developer attaches reusable, file-based expertise, called skills, to an agent in the Claude Managed Agents beta. For each skill, the request says what kind it is (`type`), which one it is (`skill_id`), and, if the developer wants, which version to use (`version`). These per-skill entries are collected in the agent's `skills` array, which the C# and Go SDKs name `Skills`.